Create Tunnel Certificate is a deprecated endpoint in the Claude API, part of the beta organization Tunnel Certificates group documented under MCP tunnels. It uses the POST method, and its path has a single placeholder, `{tunnel_id}`, which identifies the tunnel:

```
POST /v1/organizations/tunnels/{tunnel_id}/certificates
```

The path ends at `certificates`, with no certificate identifier after it.